Three members of a university robotics club installed Anthropic's Explanatory Output Style plugin, which has Claude give brief educational explanations around the code it writes. Months later, Yusuf wants a pause during competition week, Mei wants it off her laptop, and Noah wants to adjust it to his taste.

The plugin's README gives one option for each. Yusuf can disable the plugin, which keeps the code installed on his device. Mei can uninstall it, which removes the code from her device. Noah can update it, which the README describes as creating a local copy of the plugin in order to personalize it. For that local copy, the README offers a hint: ask Claude to read https://docs.claude.com/en/docs/claude-code/plugins.md and set it up. The choice between disabling and uninstalling comes down to whether the code stays on the device.